Running Claude on Google Cloud does not by itself settle when a given model retires, because the answer turns on who operates the offering. If a partner operates it, the retirement schedule is set on that side, and both status and dates can diverge from Anthropic's list; that offering is Claude Models on Google Cloud (Google managed). If Anthropic operates it, the dates published on Anthropic's model deprecations page are the ones to plan around; that offering is Claude Models on Google Cloud (Anthropic managed).